Anthropic's text watermark marks AI-generated text. As of November 3, 2026, text generated by Claude Mythos 5, Claude Opus 4.7, and Claude Sonnet 4.6 carries it on supported platforms. One caveat applies to Claude Sonnet 4.6: if a request sets `temperature`, `top_p`, or `top_k` to a non-default value, the text generated for that request might not carry the watermark.